**Tool results and the unchanged assistant message**

Tool results sent to Claude Opus 5.6 through the Messages API travel with the assistant message that came before them, and that message has to be echoed exactly as received. Empty blocks are part of it and stay in. Three changes to its `thinking` blocks each produce a 400 error: editing them, putting them in another order, or removing some of them.